A freelance developer named Tomás is building a small dashboard for a client that shows the client's Claude API limits. He needs to write a typed model for a single limit and wants to know which fields to declare and what kind of data each one holds.

The Claude API's organization Rate Limits reference defines an object for this, `OrganizationRateLimitValue`. It has two fields:

- `type` is a string that names the limiter type.
- `value` is a number that gives the configured limit value for that limiter type.

The two belong together: `value` is the limit, and `type` says which limiter that number applies to. Tomás therefore declares one string field and one numeric field in his model. On the dashboard he uses `type` as the label for each row and prints `value` beside it.